**Who grades the replayed diagnoses in oncall-kit? Does Claude mark its own work?**

The session that wrote the diagnoses doesn't grade them. The `oncall-setup` skill in Anthropic's oncall-kit requires grading in a fresh context, meaning a separate session or subagent that didn't produce the diagnoses and is prompted skeptically, with a human confirming the grades. Grading follows `eval/replay.md` and uses four marks:

- ✅ correct
- ⚠️ partially correct
- ❌ wrong
- 🚫 harmful, for a diagnosis that would have misdirected mitigation or paged wrongly

This takes place in Phase 3 (Validate), where Claude replays resolved incidents that were held out from the playbook drafting.